Four topics come together in one Code with Claude session: how to use auto mode safely, how to turn what a team knows into skills, how to connect tools through MCP, and how to do a CLAUDE.md well. Someone looking for all four of these Claude Code mechanics in a single talk will find them covered under the title "Beyond the basics with Claude Code."